**Odd one: my Go collector misses an output file on its first pass, but running it again finds it. Is my Claude Managed Agents code buggy?**

Probably not. After a Managed Agents session goes idle, its output files can take a few seconds to show up in the file list. Your first pass likely listed too early, and the rerun came after the file appeared. Build that second look into the collector: when an expected file is absent, wait briefly and list again. With the Anthropic Go SDK, that means creating a fresh iterator on each attempt. The attempt count, delay and filename below are only examples.

```go
found := false
for attempt := 0; attempt < 5 && !found; attempt++ {
    if attempt > 0 {
        time.Sleep(2 * time.Second)
    }
    files := client.Beta.Files.ListAutoPaging(ctx, anthropic.BetaFileListParams{
        ScopeID: anthropic.String(session.ID),
        Betas:   []anthropic.AnthropicBeta{anthropic.AnthropicBetaManagedAgents2026_04_01},
    })
    for files.Next() {
        if files.Current().Filename == "summary.md" {
            found = true
        }
    }
    if err := files.Err(); err != nil {
        panic(err)
    }
}
```